"Import cookies" is a button offered the first time the built-in browser opens in Claude Cowork, within the Claude Desktop app. It appears with the option "Stay signed in to your sites by importing cookies from your browser." Clicking it imports saved logins from the user's own browser in one step. The import works site by site, so the user chooses which logins to bring over. Banking, email and single sign-on sites stay unchecked by default. Import isn't available from every browser; Safari, for example, isn't supported.